Claude's web fetch in Claude Desktop on 3P can be routed through an organization's MCP server in place of the app's own fetch. The server needs a tool that accepts a `url` argument and returns the page as text, and its name goes in `replacesBuiltinTools.WebFetch` in the `managedMcpServers` entry. Neither the sandbox nor `allowedEgressHosts` restricts where that server reaches. Configuring this on more than one server disables web fetch, and a person who is given the server but has it off loses web fetch. With the setting absent, the built-in fetch stays.

```json
"replacesBuiltinTools": { "WebFetch": "read_url" }
```